Non-blocking delegation is the recommended pattern for a coding agent in which Claude Fable 5.1 hands work to subagents. The lead agent is the model instance that assigns tasks, and subagents are the helpers that carry them out. Under this pattern, the harness (the application code that runs the agent) does not force the lead to halt and wait each time it starts a subagent. The lead stays free to continue its own work while the subagents run.